Mechanics at a bicycle repair chain type quick questions into a tablet, and each question travels to Claude Opus 5.6 behind the same lengthy set of workshop procedures. The Ruby developer wants that unchanging text cached instead of treated as new on every call.

Prompt caching on the Claude API fits, since the system prompt is long and repeats. In the Anthropic Ruby SDK, `system_:` (with its trailing underscore) takes an array of text blocks, and the `cache_control` marker goes on the last block. No block classes need to be built: plain Ruby hashes work through the SDK's `OrHash` type alias.

```ruby
message = client.messages.create(
  model: :"claude-opus-5-6",
  max_tokens: 16000,
  system_: [
    { type: "text", text: workshop_procedures, cache_control: { type: "ephemeral" } }
  ],
  messages: [{ role: "user", content: "How do I true a rear wheel?" }]
)
```